Two entries that spell one HTTP header with different capitalization are easy to overlook, and so is a header value of type `bytes`. Both are conditions to check for when a project upgrades the `anthropic` Python SDK from 0.x to 1.x. The check starts by listing every place where custom headers are supplied for Claude API requests, then reading each map. Three names lead to those places: `ANTHROPIC_CUSTOM_HEADERS`, `extra_headers` and `default_headers`.

```bash
rg -n -F -e ANTHROPIC_CUSTOM_HEADERS -e extra_headers -e default_headers
```